`budget_tokens` is the Claude API field that sets a fixed token budget for extended thinking inside the `thinking` parameter. Its status depends on the model. On Fable / Mythos 5/5.1/5.2, Opus 4.7+ and Sonnet 5+ it is removed, and a request that sends it gets a 400 error. On Opus 4.6 and Sonnet 4.6 it is deprecated. All of these models should use adaptive thinking, `{"type": "adaptive"}`, in its place.